**Sketching a client for Anthropic's Access Transparency log. Which route gives me keys, which gives proofs, and which gives raw entries?**

The transparency log is in beta, so endpoints and response shapes can change. It has six read-only routes under `https://api.anthropic.com/v1/compliance/transparency_log/`:

- **Current state:** `GET /checkpoint` returns the latest signed checkpoint.
- **Keys:** `GET /keys` returns the verifier key set, the public keys that sign checkpoints.
- **Proofs:** `GET /inclusion` returns an inclusion proof for one event. `GET /consistency` returns a consistency proof from a checkpoint you hold to the latest one.
- **Raw data:** `GET /tile/{level}/{index}` returns a Merkle hash tile. `GET /tile/entries/{index}` returns an entry bundle of leaf bytes, where a leaf is an event's serialized fields.